**Q: New to this. Which DataGrail plugin tools should I look for if my job is cookies and consent banners?**

Five of the tools in the DataGrail plugin for Claude have names that refer to cookies, tags, banners or consent. Two use the `fetch_` prefix: `fetch_cookies` and `fetch_tags`. Three use the `get_` prefix: `get_banner_status`, `get_consent_privacy_policies` and `get_consent_updates`. They are part of the 24 tools named on the plugin's page in the Claude marketplace, where DataGrail is described as "Secure, production-ready AI orchestration for privacy". That page names each tool but does not describe its inputs or what it returns.